A paralegal handles long vendor contracts that arrive with several attachments, and he wants to see how the tool plans to divide them up before it begins reading. A colleague who processes simple agreements would rather skip that step. The commercial-legal plugin in Anthropic's claude-for-legal GitHub repository has a preference for this, `confirm_routing`, and its default is on. With it on, the reviewer first confirms the routing decision with the user: which skill or skills will run, and which exhibits attach to which skill. The alternative is for the reviewer to proceed silently. The plugin's cold-start-interview skill, the conversation that writes the team's practice profile, raises the choice among its review workflow preferences in Part 3 and asks which way the user prefers.